**How do identity provider groups map to permissions in self-hosted Claude Managed Agents? If someone matches two rules, does the first one apply?**

The highest matching role wins, so list order doesn't decide it. In an entry of `auth.issuers`, the list of OpenID Connect issuers the self-hosted server accepts, `roles` holds pairs of `group` and `role`. A role is `admin`, `developer` or `user`.

A `group` value matches exactly or works as a pattern: `*` stands for any run of characters, and `?` stands for a single character. This fragment of an issuer entry uses placeholder group names:

```yaml
roles:
  - group: "team-?"
    role: user
  - group: "eng-*"
    role: developer
  - group: platform-admins
    role: admin
```

A caller in both `eng-backend` and `platform-admins` gets `admin`.